A corporate strategist does most of his AI work in ChatGPT. He wants S&P Global's deal-summary instructions available for one acquisition project without affecting his other conversations.

The S&P Global Plugin's skills are markdown files, and its README lists three ways to use them in ChatGPT. He can paste the skill content into Custom Instructions, found under Settings → Customize ChatGPT. He can upload it as a knowledge file within a Project. Or he can add it to a Custom GPT's configuration.

Scope is what separates the first two. The README says custom instructions apply globally across sessions, while Project-level files scope the context to a specific workflow. For a single acquisition project, the Project upload matches his goal. The skills also require access to S&P Global data through a subscription.